`APIUserAbortError` is the error that the Anthropic TypeScript SDK throws when your own code cancels a call. There are two triggers: aborting a request through the `signal` request option, which takes an `AbortSignal`, and calling `abort()` on a stream created by `client.messages.stream()`. This error is not caused by a failed connection or by an error response from the Claude API, yet a check for `APIError` still matches it.